**One block shape for prompts, tool output and agent replies**

Text has the same wrapper in both directions of a Claude Managed Agents session (beta `managed-agents-2026-04-01`). A user's prompt, a custom tool's output and the agent's reply each appear as blocks like `{"type": "text", "text": "..."}` in an array. That array is the `content` field of `user.message`, `user.custom_tool_result` and `agent.message`. An approval decision uses other fields, so `user.tool_confirmation` holds `tool_use_id` and `result` in place of text blocks:

```json
{ "type": "user.tool_confirmation", "tool_use_id": "sevt_abc123", "result": "allow" }
```